**Choosing a Microsoft 365 connector under HIPAA**

An organization that follows HIPAA and runs Claude Desktop on third-party inference has two warnings to observe. First, PHI has to stay out of any session that uses Claude Platform on AWS or Claude Models on Google Cloud (Anthropic managed), because Anthropic's BAA does not extend to Claude Desktop on those providers, and enabling HIPAA readiness doesn't change that. Second, Anthropic's hosted Microsoft 365 server, known as the remote connector, has had no HIPAA compliance evaluation. The connector such an organization should choose is the local Microsoft 365 connector.